**`StreamResponse` became iterable (Anthropic Java SDK 3.3.0)**

`StreamResponse`, a stream response type in the Anthropic Java SDK client, was made iterable in version 3.3.0, released on 2026-10-23. It was the only client change in that version. The other feature of 3.3.0 was on the API side: Claude Tag endpoints for Claude Enterprise organizations.